**Q: What is Intuit Accountant Suite in the Claude marketplace?**

Intuit Accountant Suite is a connector listed in the Claude marketplace and built for accounting and bookkeeping firms. It lets a firm work on its clients' QuickBooks books from inside Claude. The listing sums up the job in one line: "Categorize, reconcile, close and report on QuickBooks client books, built for accounting and bookkeeping firms." Those four verbs cover sorting transactions into categories, reconciling accounts to their statements, closing the books and producing reports. The intended user is a firm that keeps books for clients, and the books in question are those clients' QuickBooks books.